**Q: New to this. I have an OpenTelemetry collector running on my machine and picked `otlp` as the exporter in Claude Code. How do I tell Claude Code where the collector is?**

The OTLP exporter needs a protocol and an endpoint, plus headers if your collector requires authentication. Set them as environment variables before you run `claude`. Here is a full setup for a local collector over gRPC:

```bash
export CLAUDE_CODE_ENABLE_TELEMETRY=1
export OTEL_METRICS_EXPORTER=otlp
export OTEL_LOGS_EXPORTER=otlp
export OTEL_EXPORTER_OTLP_PROTOCOL=grpc
export OTEL_EXPORTER_OTLP_ENDPOINT=http://localhost:4317
export OTEL_EXPORTER_OTLP_HEADERS="Authorization=Bearer your-token"
claude
```

Leave out the headers line when no authentication is needed. One exception: terminal sessions that export to an **OTLP endpoint** set in the Enterprise Admin Console don't follow your endpoint or protocol variables.